**I'm new to open source. If I report a bug in Anthropic's claude-cookbooks repo, what sort of reply does their issue command model, and would I be expected to fix it myself?**

Under the template, you are invited to fix it but not required to. The `review-issue` command, which has Claude draft replies to GitHub issues, gives this example Bug Report Response:

```
Hi @username, thanks for the detailed report!

I can confirm the link is broken. Would you be open to submitting a PR to fix this? If so, please ensure you use [signed commits](https://docs.github.com/en/authentication/managing-commit-signature-verification/signing-commits).

If you'd prefer not to submit a PR, no worries - we'll get this fixed.
```

The broken link is the template's sample problem. A PR (pull request) should use signed commits, and the reply links GitHub's documentation on signing them. If the reporter declines, the maintainers say they will handle the fix.